**`This Google credential was refused`**

`This Google credential was refused` appears in an error's details when Claude Desktop 18.57950.2 or later, on 3P with Google Cloud's Agent Platform (formerly Vertex AI), rejects a Google credentials file. These versions check the file before using it. A file is refused if its `token_url` or `service_account_impersonation_url` is outside Google's own services, or if its `universe_domain` isn't `googleapis.com`. Requests then fail. On macOS and Linux, the check skips a file that only root can change, in folders that only root can write.